A contractor writing a custom recorder for a sports coaching app has a video frame object in hand and needs to reach the pixel data inside it. In the Zoom Video SDK, that object is `YUVRawDataI420`, and the raw video capture example in the partner-built Zoom plugin (anthropics/knowledge-work-plugins) lists how to get at its planes. `GetYBuffer()` returns the Y plane, which holds luminance (brightness). `GetUBuffer()` and `GetVBuffer()` return the U and V planes, which hold chrominance (color). All three return `char*`. For the total buffer size, `GetBufferLen()` returns an `unsigned int`. The example's recorder writes the planes to a file in sequence, with `ySize` equal to width times height and `uvSize` a quarter of that:

```cpp
m_outputFile.write(data->GetYBuffer(), ySize);
m_outputFile.write(data->GetUBuffer(), uvSize);
m_outputFile.write(data->GetVBuffer(), uvSize);
```